Wrong answers clustered in one place when Haiku 4.5 and low-effort Sonnet decided insurance claims with Opus available for help: borderline escalation cases that the cheaper model ruled on alone. Every claim on which it did ask Opus was decided correctly. This finding from the Claude Cookbook cost optimization guide, dated August 9, 2026, shows that a driver model can fail by never requesting a consult, which is a pitfall of the Claude API's beta advisor tool.